Amazon Bedrock's model list for Resumable Messages has ten entries. The feature is a Messages API beta that returns a resumption token when a long turn pauses, so that a later request can continue the turn. By family, the entries are Claude Fable 5.1 and Claude Fable 5, Claude Mythos 5.1 and Claude Mythos 5, Claude Opus 5.5, Claude Opus 5 and Claude Opus 4.8, Claude Sonnet 5.5 and Claude Sonnet 5, and Claude Haiku 5.5. The beta isn't available in AWS GovCloud.